Halfway through long troubleshooting chats, a printer-support bot forgets the customer's device details. A `get_device_profile` tool fetched them early on, and the automatic removal of old tool output later discarded them.

The removal comes from tool result clearing (`clear_tool_uses_20250919`), a strategy of the context editing beta on the Claude API, enabled with `context-management-2025-06-27`. Its `exclude_tools` option takes a list of tool names whose uses and results are never cleared. In the Python SDK, the request parameter looks like this:

```python
context_management={
    "edits": [
        {
            "type": "clear_tool_uses_20250919",
            "exclude_tools": ["get_device_profile"],
        }
    ]
}
```

Java and PHP spell the option `excludeTools`, while C# and Go spell it `ExcludeTools`. The cost is space: an excluded tool's results stay in the conversation and go on occupying context.